**Some of my Claude API requests may run into the server's time limit. Is a timeout error the only possible outcome?**

Not if you enable Resumable Messages, a Claude API feature that is in beta. It is meant for requests that can reach the server's time limit, and it changes how such a request ends:

- Without it, reaching the limit produces a `timeout_error`.
- With it enabled, the request finishes as a 200 response whose stop reason is `stop_reason: "server_timeout"`.

This affects where your code detects the condition. Because the status is 200, you recognize a request that hit the limit by checking `stop_reason` for `"server_timeout"`. You have to enable the feature to get this behavior.